The notes file for a karaoke app's setup holds a jumble of values: an AWS account number, a bucket name, and a long string nobody labeled. The developer tidying it wants to know which string is Anthropic's reference to the bucket and whether it can be thrown away.

The prefix identifies it. Registering an Amazon S3 bucket through the Admin API for customer-owned storage in Enterprise Frontier Safeguards (EFS, in beta) returns an External Storage, Anthropic's record of that bucket. Its `id` starts with `estrg_`, as in `estrg_01SDCCSbTxrXDpWc1phhtcfK`. Later setup steps use this value, so it has to be kept. In the Anthropic Python SDK, it is the `id` attribute of the object that `client.beta.organization.external_storage.create(...)` returns. The developer labels the `estrg_` string in the notes and updates the script to save it at each registration.